Suppose a `session.status_terminated` webhook tells you that a Claude Managed Agents session has terminated, and you want to look at the agent's actions in that session. The webhook reports the termination; for a view of what the agent did, open the session viewer in the Claude Console. Managed Agents is in beta, under the header `managed-agents-2026-04-01`.